**Q: A colleague told me Zoom Mail labels accept both PATCH and PUT. Is that true? What else can I do with labels?**

Your colleague is correct. In the Zoom Mail API, as inventoried by the partner-built Zoom plugin for Claude in Anthropic's knowledge-work-plugins repository, the path `/emails/mailboxes/{email}/labels/{labelId}` supports PATCH (`patch_label_in_mailbox`) and PUT (`update_label_in_mailbox`). The same path also takes GET to fetch the specified label (`get_label_in_mailbox`) and DELETE to remove it from the mailbox (`delete_label_from_mailbox`).

Two more operations use the path without a label ID, `/emails/mailboxes/{email}/labels`. GET lists the labels in the mailbox (`list_labels_in_mailbox`), and POST creates a new one (`create_label_in_mailbox`). That makes six operations under the Labels tag.